**Best practices in the Zoom plugin's rate-limiting guide**

The rate-limiting guide of the partner-built Zoom plugin, in Anthropic's knowledge-work-plugins GitHub repository, lists five best practices for easing pressure on Zoom API rate limits. In order, they are caching GET responses, using webhooks instead of polling, using list endpoints with pagination, distributing bulk creates across users, and using QSS for quality data. QSS is the push-based option that the guide prefers over polling the Reports API for Quality of Service data.